**`stream.updateVirtualBackgroundImage()`**

`stream.updateVirtualBackgroundImage()` sets the virtual background in the Zoom Video SDK for Web. Passing `'blur'` blurs the background, passing an image URL applies a custom one, and passing `undefined` removes it. Because some devices do not support virtual backgrounds, the Zoom plugin for Claude says always to check `stream.isSupportVirtualBackground()` first.

```javascript
const stream = client.getMediaStream();

if (stream.isSupportVirtualBackground()) {
  await stream.updateVirtualBackgroundImage('blur');
  await stream.updateVirtualBackgroundImage('https://example.com/bg.jpg');
  await stream.updateVirtualBackgroundImage(undefined);
} else {
  console.log('Virtual backgrounds not supported on this device');
}
```